**Q: Suppose the same lemma has resisted a couple of rounds in `/math-proof:siege`. Does anything get a fresh pair of eyes on it?**

One query does. When the same missing statement, the single unproved step toward the [GOAL], has already been attacked in two earlier rounds, the Escalation rule gives one worker only the statement and the statements of the cited ledger entries. It receives no proofs and no sketch from the judge. That worker must first derive for itself that the statement would complete the [GOAL], then attack it by a first move that none of the listed attempts used. If it finds that the derivation does not go through, or that the statement is implausible, it says so, and the judge acts on that result under the progress test.